Getting a bot to post its first message in Zoom Team Chat takes eight steps. The developer reads the API Selection Guide, completes Environment Setup and obtains credentials, then enables Team Chat in Features and configures the Bot Endpoint URL and Slash Command. Next, ngrok is set up for local testing and a webhook handler is implemented, and the first chatbot message is sent last. This sequence is the Zoom Chatbot API checklist given by the `build-zoom-team-chat-app` skill in the partner-built Zoom plugin for Claude.